**Claude in Slack said the API request timed out. Should I wait a couple of minutes for it to try again?**

No, mention it. Two Claude Tag messages always ask for a mention and never promise an automatic retry:

- "The API request timed out and I stopped after retrying. Mention me to continue."
- "An API server error cut my last response short, so it may be incomplete. Mention me to continue."

For either one, mention Claude in the same Slack thread to continue. They differ from the message "I hit repeated API server errors. I'll retry automatically in about 2 minutes", where the conversation wakes again on its own and you can just wait.